A clinic's attorney has marked up the agreement that the insurer Curative sent over and wants to know who reconciles her edits and what follows the signature.

Her edits are redlines, meaning proposed changes to the contract text. Anthropic's November 10, 2026 article says that during negotiations Curative's contracting agent, Gwen, checks a practice's redlines against Curative's policy document. Gwen then writes Python to merge both sides' changes into a final document. The path from the website form to signature can be as quick as an hour.

Signing triggers further steps handled by other agents. A separate credentialing agent checks the provider's licenses, and agents load the provider's data and contract so that claims can price against it.